**Are the citation indices character offsets?**

*I tried slicing my document string with `start_block_index` and `end_block_index` from a Claude API search result citation and got one letter back. What am I misreading?*

Those fields count blocks, not characters. A `search_result` block, which carries your retrieved content to Claude, holds a `content` array of text blocks. When Claude cites a result that has several of them, `start_block_index` and `end_block_index` say which entries of that array the citation covers.

You often don't need to slice anything, because `cited_text` already contains exactly the text of those blocks, concatenated. It equals `content[start_block_index:end_block_index]` joined together. Claude cites whole blocks and never a substring within one, so the text block is the smallest unit a citation can point to. The `cited_text` value is not counted toward output tokens.